**The stream and the history: two views of a Managed Agents session**

A session in Claude Managed Agents (reached through the SDK's `client.beta.sessions` namespace) exposes its events in two ways. The *stream* is a long-lived Server-Sent Events (SSE) connection, opened in Python with `client.beta.sessions.events.stream(session_id=session_id)`. The *history* is a list, fetched with `client.beta.sessions.events.list(session_id=session_id)`.

The stream has no memory. Each connection carries only what the session emits after that connection opens. When an httpx read timeout or a brief network failure cuts it, a replacement connection starts from the present, and whatever happened in between never appears on it. Those events have to be read from the history.

Neither view is enough alone, so a client combines them in a procedure called *consolidation*, which runs on the first connection and on every later one. The stream is opened first and the history is requested second, so the two overlap in time. The client emits the history, continues with the stream, and uses `event.id` to discard anything that arrives through both.

One kind of history entry gets special handling. An event whose `processed_at` is empty is still in the queue, and the stream will deliver it once the server has processed it. The client passes over that entry and leaves its ID out of the set of seen IDs. Recording the ID would make the later streamed event look like a duplicate, and it would be thrown away.

The history can also contain calls addressed to the client, such as custom tool calls. Two groups must not be started: calls that already have a result, and calls that the client's own record shows it began earlier. The client answers all the others.